Halfway through an analysis, an oceanographer's script fails to download buoy readings from a public data portal, although the site opens fine in his browser. The script is Claude Science code running on a server he connected, inside the sandbox, which limits which files and sites code can reach.

The fix is to ask Claude to allow that site, naming it in the chat. If the machine's admin limits sites, or if Claude Science uses his organization's proxy, he asks for permitted sites one at a time, instead of asking to open websites in general.

He may not always see a confirmation. In **Auto** mode, or if he chose **Always allow** for an earlier site, Claude can allow sites without asking him to confirm.